Migration of projects to the new Claude Security experience has ended. For a project that wasn't moved from the earlier version, a user can create a new project for the same repositories. That new project doesn't include any findings from the earlier version, and its setup and scans are charged at token cost. Old findings that are still needed require contacting the account team or Support by January 12, 2027. Claude Security is in beta on Enterprise plans.